Low-urgency calls can eat into a Priority Tier commitment, because Claude Messages API requests from an organization holding one use Priority Tier by default. Priority Tier is the legacy prioritized tier, limited to existing commitments. To have a particular request draw on standard tier capacity alone and leave the committed capacity untouched, pass `service_tier="standard_only"`. A Python SDK call to Claude Sonnet 4.6 looks like this:

```python
client = anthropic.Anthropic()

message = client.messages.create(
    model="claude-sonnet-4-6",
    max_tokens=1024,
    messages=[{"role": "user", "content": "Suggest a title for this week's notes."}],
    service_tier="standard_only",
)
print(message.usage.service_tier)
```